`state` is the field in the Record Heartbeat response that gives the current state of the work item. Record Heartbeat is the beta Claude API endpoint `POST /v1/environments/{environment_id}/work/{work_id}/heartbeat`, which maintains the lease on a work item in a self-hosted sandbox environment. The field takes one of five values: `"queued"`, `"starting"`, `"active"`, `"stopping"` or `"stopped"`.